The `/validate-data` skill in Anthropic's knowledge-work-plugins data plugin gives advice for preventing join explosion, the pitfall in which a many-to-many join multiplies rows and inflates counts. Row counts should always be checked after joins. When entities are counted through a join, the skill says to use `COUNT(DISTINCT a.id)` instead of `COUNT(*)`:

```sql
SELECT COUNT(DISTINCT a.id) FROM table_a a JOIN table_b b ON a.id = b.a_id;
```

Here `a.id` identifies the entity in `table_a`.